Twenty dreams is the most a plain call to the Claude API's beta dream-listing endpoint returns, and one hundred is the ceiling a caller can request. Any whole number from 1 up to that maximum is allowed. To change the count, set the optional `limit` query parameter on List Dreams (`GET /v1/dreams`), for example to 100 when an application wants the largest page available.